**Q: New to this. My `/skill-doctor` report in Claude Code points at a long list of skills I could disable. Where do I begin?**

Sort by cost. Look at the skills for which the report says where to turn them off, and deal first with the ones that have the highest context cost. Each skill in Claude Code's skill listing adds to your context on every turn, so an expensive skill is charging you that amount again and again. As an example, if the report points to two skills you never invoke and one costs much more context than the other, disable the costly one first and work downward from there.